Deshawn, a product researcher, feeds Claude one instruction at a time: read this note, now the next one, now compare them. Five interviews take him twenty messages.

In the new Claude experience, which merges chat and Claude Cowork, he can hand over the whole task. He describes the outcome, for example, "Go through these five interview notes and pull out the top themes, with a quote for each." Claude then works through the steps on its own, searching the web, reading his files, running code, and putting the results together. He doesn't have to break the work down or pick a mode first, and a quick question still gets a quick answer. Several tasks can run at the same time, so he can start a second one meanwhile.

This is rolling out on Pro, Max, and Ultra, and on Team and Enterprise where Chat and Cowork unified is on.